Token counting and `usage` are the two ways to measure context window consumption on the Claude API, and they work at different times. The token counting API is called before a request is sent and gives an estimate. The `usage` field comes back in every response and records what that request actually consumed.